A bookkeeper enters figures into a program installed on his computer, moving through the same screens every week. He wonders whether Claude could do the clicking for him.

Computer use is the Claude feature for this. It lets Claude use apps on a computer directly by clicking, typing, and navigating the screen. It works only while Claude Desktop is open, so the bookkeeper has to keep the app running during the task.

Access depends on the plan. Computer use is available on Pro, Max, and Ultra. On Team and Enterprise plans it is rolling out to organizations gradually in beta and works once an owner turns it on, so a bookkeeper at such a firm needs an owner to enable it.

Claude's default of asking before permanently deleting files in connected folders doesn't cover computer use.